Some tasks outgrow a single conversation, and a review that spans hundreds of documents is a typical one. An agent can still take such a task on by writing a program that spreads it across other agents, with phases and agents particular to that program. The author is the agent that the session runs, working from your description of the job. In Claude Managed Agents, this beta feature is called dynamic workflows.